**Moving a refused file to UTF-8 in Claude Code**

Two routes lead to UTF-8 after Claude Code rejects a change with `File is not valid UTF-8`. If you want to keep the content and modify it, convert the file, or fix its invalid bytes when UTF-8 was the intended encoding, and have Claude retry with Edit. If the whole file is to be swapped for fresh UTF-8 text, the order is deletion first and then a call to Write.